**Our ticketing sync pulls from the Claude Security API, and it just imported a pile of old findings as brand new. What changed?**

That's a side effect of the move from the earlier version of Claude Security, retired on November 23, 2026, to the new experience. In the Claude Security API, moved projects and findings have new IDs and are dated at the move, so a tool that imports findings may see them as new even though you've handled them before. Keep in mind as well that some moved projects arrived paused; in the API, such a project has the status `paused`. Claude Security is in beta on Claude Enterprise plans.